**Display name** and **KMS key ARN** are the two fields you fill in when adding a key for customer-managed encryption keys (CMEK) on Claude Platform on AWS. Sign in to the Claude Console through AWS, go to the Data retention page, and click **Add key** under **Encryption keys**; if that section is absent, choose **Organization** in the dropdown at the top. Enter the name, then select the key in the ARN field, or click **Enter ARN manually** and paste the ARN if the key isn't offered. Finish with **Add**.